**Am I right that one data file is shared between the storefront and the portal in the anthropics/commerce-agents travel example? Which files feed what?**

You are right, and the shared file is `merchant_occupancy.json`. It supplies the portal's occupancy calendar and also the storefront's count of remaining rooms. The other fixtures in the ACME Travel `data/` folder are listed under one surface each. The storefront is fed by `catalog.json`, `users.json`, `orders.json`, `policies.json` and `memory-seed.json`. The merchant portal is fed by `merchant_metrics.json`, `merchant_campaigns.json` and `merchant_messages.json`.